**Budgeting engineer time to train a detection model for EFS. How long does integration take?**

*I figured that since the data sits in our cloud account, we supply the detection logic too.*

You can drop that line item, because Enterprise Frontier Safeguards (EFS, in beta) doesn't accept classifiers from customers. Your traffic is checked by Anthropic's automated safety monitoring: automated systems that look for patterns of misuse across many requests.

Your organization's part lies elsewhere. EFS includes customer-owned storage, which is a bucket in your own cloud account, and review of Safety Cases by people at your organization. The monitoring analyzes data stored in your account and your team reviews the findings, but the checking itself is Anthropic's, and you can't add your own classifiers to it.